**Q: A teammate insists commas never work in Claude Code hook matchers and that I have to use pipes. Is that still true?**

That was true of older releases only. From Claude Code v2.1.191 on, the two separators are equivalent inside the single `matcher` string, so these values match the same tools:

```
"Edit|Write"
"Edit,Write"
```

Before v2.1.191, a comma fell through to regex evaluation and the matcher never matched, which is probably what your teammate remembers. Anyone still on one of those versions should use `|` or upgrade Claude Code. Whichever separator you pick, keep all the tool names in one string, since an array isn't a valid `matcher`.